**Is there a ready-made way to get Claude to size up a company's competitors in Anthropic's financial services repo?**

Yes. Anthropic's GitHub repository anthropics/financial-services, titled Claude for Financial Services, has a vertical plugin named financial-analysis. A vertical plugin bundles skills, slash commands and data connectors. This one includes a slash command called `competitive-analysis`, whose definition opens with this header:

```
---
description: Create a competitive landscape analysis
argument-hint: "[company or industry]"
---
```

The argument hint shows what to pass in: either a company or an industry. The file is `plugins/vertical-plugins/financial-analysis/commands/competitive-analysis.md`. As with the rest of the repository, the output is draft analyst work for review by a qualified professional and is not investment advice.